**Code review request:** what order should I test a `JsonField` in so that I cover every outcome? Anthropic Java SDK, field obtained from an underscore method.

Start with `isMissing()`, which is true when the property is absent from the JSON response. Next comes `isNull()`, for a property set to literal null. Past both checks, read the value: `asString()` returns an `Optional<String>`, and `asNumber()` and `asBoolean()` are also available. When the value isn't the documented type, `asUnknown()` combined with `convert` attempts to deserialize it into your own class.

```java
JsonField<String> id = client.messages().create(params)._id();

if (id.isMissing()) {
    // absent from the response
} else if (id.isNull()) {
    // literal null
} else {
    Optional<String> jsonString = id.asString();
    Optional<MyClass> myObject = id.asUnknown().map(value -> value.convert(MyClass.class));
}
```